A media group with a newspaper, a radio arm and a streaming arm hoped that one call with its top-level credential would return the signed access records for all three. The Access Transparency transparency log (beta) does not aggregate: each request reads the log of exactly one organization.

With a parent-organization-level key, every request must carry the `organization_id` query parameter naming a single enrolled child organization, so the group's job loops over its three children. The parameter takes either the `org_...` tagged ID or the organization UUID.

If the radio arm runs its own check with an organization-level key, it reads its own log and may omit `organization_id`. When it does send the parameter, the value has to name the key's own organization.